On Monday, a finance analyst named Tomasz had Claude Code publish a page of weekly spending figures. On Friday he opens a fresh session, and his plan is to rebuild the whole page and circulate a second link.

He doesn't need to start over. The page is a Claude Code artifact, an interactive web page hosted on claude.ai (Pro, Max, Ultra, Team, and Enterprise plans), and a session other than the one that created it can update it. Tomasz has two ways to point Claude at it. He can paste the artifact's URL into his prompt:

```text
Update https://claude.ai/code/artifact/5fbea6f3-... with today's numbers.
```

Or he can run the `/artifacts` command, select the artifact in the list, and attach it to the new session. Once Claude has the artifact by either route, he asks for Friday's figures.